Mei is about to ship a new version of her team's login service on a Thursday afternoon and worries she has forgotten something. The `/deploy-checklist` command in Anthropic's knowledge-work engineering plugin, found in the `anthropics/knowledge-work-plugins` repository, produces a pre-deployment checklist. She gives it the service name and version:

```
/deploy-checklist auth-service v2.3.0
```

The list is customized to the service and to what is changing in it. It covers four things: verify tests, review changes, check dependencies, and confirm the rollback plan. Working down it, Mei finds that her tests pass and her changes are reviewed, but nobody has agreed how to undo the release if it fails, so she settles that with her lead before deploying.